**Q: The server came up fine, but sandboxes never start. Kubernetes, self-hosted Claude Managed Agents, upgraded from 0.16.0 last night. Where do I look?**

Check two causes that affect upgrades from 0.16.0 or earlier.

**An open network route.** When `egress.mode` is `closed` or `gateway`, sandboxes don't start if they can reach the internet over IPv6 or reach node-level DNS, such as NodeLocal DNSCache. Run the startup checks yourself and close any route that they find open.

**Preloaded images.** If your images are already loaded on the nodes, `image.pullPolicy` has to be `IfNotPresent`, or sandboxes don't start. Set it in every sandbox values file, so check each one if you have more than `cma-values.yaml`.